**`usage` and `totalTokens` on a completed `AgentOutput`**

`usage` and `totalTokens` appear on the `"completed"` variant of `AgentOutput`, the result of the `Agent` subagent tool in the TypeScript Agent SDK. Claude Code fills both from the subagent's final API request. They are not sums over the whole run, despite the word "total" in `totalTokens`. The same scope applies to `usage.service_tier`, typed `string | null`, which is the service tier string the API reported on that last request.